A newly licensed agent at a small agency has to prepare a quote for a hair salon. She worries about gathering details that turn out not to matter and about the order in which things get done.

The MGT Quoting plugin, which lets licensed agents quote MGT small-business commercial insurance from Claude, follows a set sequence. She names the product she wants, and Claude works through MGT's quoting steps for that product:

1. It classifies the business.
2. It asks only for the details that product needs.
3. It creates a draft quote.
4. It validates the draft before rating.

Because the questions depend on the requested product, she is not asked for details that the product doesn't need. Validation comes ahead of rating, so the salon's draft is checked first. The quote stays subject to MGT underwriting review.